**Pausing a broken Claude sign-up flow and retesting it**

Suppose you add your connector from its live listing, click **Continue with Claude**, and the connection fails. Anthropic support can switch the dialog box off while you repair the problem, so contact them with that request. For another attempt as a first-time user, log out of your product, delete the account that the test made there, and remove the connector from Claude. These steps apply to the listing test of sign-up from your connector, which belongs to the Sign in with Claude beta.